A ferry operator's health report paints every collection of Claude plugins green or red depending on whether its last pull from Git worked. One collection, filled only by direct uploads, has been red since the day it was made.

The report reads `sync_status` on the marketplace object in the Plugins API (Claude Enterprise organizations only; `GET /v1/organizations/plugin_marketplaces` with an Enterprise Admin API key and `read:plugins`). The field holds the outcome of the most recent synchronization: `success`, `in_progress`, `failed_content`, `failed_transient`, `failed_auth` or `failed_limits`. It is `null` until a synchronization is first attempted, and that never occurs for a marketplace whose `source` is `manual`.

The report's rule of "anything but `success` is red" catches both `null` and `in_progress`. It should reserve red for the four `failed_` values, and show a neutral state for `null`, which is permanent on a `manual` marketplace.